A student without a `study-plan.yaml` file still has practice results recorded by the law-student plugin of Anthropic's claude-for-legal repository: they go to `~/.claude/plugins/config/claude-for-legal/law-student/session-history.yaml`. Where the plan file is present, the results are instead appended to `session_history` inside it, in the schema that the `study-plan` skill lays out. Choosing between the two locations at the close of a session is the job of the `session` skill.